**Troubleshooting: the CA uploaded cleanly, but Claude Enterprise MCP tunnel requests fail**

*Symptom.* You supplied your own certificate authority (CA) to an MCP tunnel in Claude Enterprise. The upload reported no error, yet each request fails.

*Why a clean upload settles little.* Acceptance at upload does not show that a CA satisfies all of Anthropic's certificate requirements. Both the CA and any server certificate you issue from it have to comply, so examine both.

*Check the CA's type first.* See whether the uploaded certificate is a self-signed root or an intermediate CA, which is a CA signed by another CA. An intermediate produces exactly this symptom: no upload error, then a failure on every request if it is the tunnel's only CA. The tunnel needs a private, self-signed root that is used for the tunnel and nothing else.

*Then check the server certificate, if you issued it.* Compare it against these requirements:

- **Direct signature.** The signer must be a CA that is active on the tunnel, with no intermediate in between. Active means added, not revoked and not expired.
- **Dates.** The server certificate must itself be within its validity period.
- **Key identifiers.** Its `AuthorityKeyIdentifier` must be present and equal to the CA's `SubjectKeyIdentifier`.
- **Extended usage.** If an `ExtendedKeyUsage` extension appears, `serverAuth` must be among its values. Leaving the extension out is allowed.

Suppose an internal root signed an intermediate, and the intermediate signed the server certificate. Uploading the intermediate breaks the type rule. Uploading the root breaks the direct-signature rule, because the root did not sign the server certificate.